Different base prices can end in the same cached-token bill. Claude Fable 5.2 at $8 per million input tokens and Claude Opus 5.6 at $4 both work out to $0.20 per million tokens read from the prompt cache, since their shares are 2.5% and 5%. The 2.5% share also covers Claude Fable 5.1, Mythos 5.1 and Mythos 5.2, and the 5% share covers Claude Opus 5.5, Sonnet 5.5 and Sonnet 5.6. For the rest, including Claude Haiku 4.5, the cache read rate is 10% of base input.